A neurology fellow reading a draft protocol finds that twelve hypothetical patients are assigned to a group by chance but leave before taking any study drug. He asks whether they belong in the main analysis. The answer depends on which dataset is meant, as defined in Section 9.3 of the clinical trial protocol template in Anthropic's clinical-trial-protocol skill (repository anthropics/healthcare).

The Intention-to-Treat (ITT) Analysis Dataset is all randomized participants, so those twelve stay in it. A Modified Intention-to-Treat Analysis Dataset is narrower. The template's example is participants who took at least one dose of study intervention and/or have some particular amount of follow-up outcome data. Under a one-dose definition, the twelve would fall outside the modified set. Because that wording is only an example, the fellow's team writes out its own definition, since the template asks protocols to clearly describe who each dataset includes.